**I banned Inter and Arial in my prompt, so the font problem is solved, right? Though now I keep getting Space Grotesk.**

Banning those two covers only part of it. The Claude Cookbook's frontend aesthetics prompt (October 2025, used in the guide with `claude-sonnet-5-5`) does steer Claude away from generic fonts like Arial and Inter and toward fonts that are beautiful, unique, interesting and distinctive. It then adds a second warning, telling Claude that it still tends to converge on common choices across generations, with Space Grotesk as the named example. To counter that, the prompt asks for variation explicitly:

```text
Vary between light and dark themes, different fonts, different aesthetics.
```

Add a similar instruction next to your list of banned fonts.